**The 200 response of Set Connector Request Block**

Set Connector Request Block, in the Claude API's beta Connectors API for Claude Enterprise organizations, answers a successful call with HTTP 200 and a `BetaConnectorRequestBlock`. The object has a `type` of `"connector_request_block"`, a `created_at` timestamp, and a nested `directory_connector` object describing the blocked connector:

```json
{
  "created_at": "2019-12-27T18:11:19.117Z",
  "directory_connector": {
    "id": "id",
    "description": "description",
    "directory_url": "directory_url",
    "name": "name",
    "type": "directory_connector",
    "url": "url"
  },
  "type": "connector_request_block"
}
```